**`plugin_id` in Get Plugin Usage**

`plugin_id`, a string-or-null field in the Claude API's beta Get Plugin Usage response (`GET /v1/organizations/analytics/plugins`), does not yet hold an ID. Its value is currently the same as `qualified_plugin_name`, the plugin and marketplace name such as `serena@claude-plugins-official`. A future API version will return the plugin's ID in `plugin_id` instead, moving there the ID that `organization_plugin_id` provides today.